**Q: I want a $25 session cap on my `anthropic_beta_deployment`. So `amount = "25"` in the Terraform budget?**

That would set a cap of twenty-five cents. In the Anthropic Terraform provider, the required `budget.limit.max_list_cost.amount` is counted in minor units of the currency, which for USD means cents. Write "2500" for $25.00; "50" is fifty cents. The format is an integer decimal with no leading zeros, and it must be quoted. The schema makes it a string rather than a number so that no float rounding is ever applied to the value.

```terraform
max_list_cost = {
  amount   = "2500" # $25.00
  currency = "USD"
}
```